A brand designer has used Claude's design tool at its own web address for months and has heard the address is going away. She wants to know why, and how long she has. Claude Design began as a standalone site at claude.ai/design. Since September 16 it has also worked inside every Claude conversation, where it can draw on her context, files, and connectors. On October 8, 2026, Anthropic announced that it is folding the standalone site into Claude, giving as its reason that running two versions slows down fixes for both. The standalone site stays at claude.ai/design until December 14, which Anthropic said leaves time to move over. Anthropic also published a migration guide with more information.